**A colleague insists that an access key and secret are the only way into Claude on Amazon Bedrock. Is that right?** *I run platform engineering, and setting up IAM roles for each product group is slowing us down.*

Your colleague is mistaken. Amazon Bedrock also accepts a bearer token in place of AWS credentials. The option suits corporate environments like yours, where teams need to reach Bedrock without looking after AWS credentials, IAM roles, or account-level permissions.

A team holding a token has two ways to use it with Anthropic's SDKs. It can set the `AWS_BEARER_TOKEN_BEDROCK` environment variable, or pass the token to the client. In Python, the second form is:

```python
from anthropic import AnthropicBedrock

client = AnthropicBedrock(
    api_key="your-bearer-token",
    aws_region="us-west-2",
)
```